# Code review: displaying a blocked connector

This Python function formats one item from the `data` array of List Connector Request Blocks (`GET /v1/organizations/connector_request_blocks`), part of the Claude API's beta Connectors API for Claude Enterprise organizations. Each item is a block that stops members from asking for one directory connector in claude.ai.

```python
def describe(block, enabled_mcpsrv_ids):
    c = block["directory_connector"]
    path = c["url"].split("/", 3)[3]
    enabled = c["id"] in enabled_mcpsrv_ids
    return f'{c["name"].upper()}: {c["description"]} {path} {enabled}'
```

**Comment 1, `path`.** The `url` field carries only the origin of the server's URL, in the form scheme://host[:port]. It never has a path or query, so there is nothing to extract. It is also null when the listing has no fixed URL (none, or one chosen at enable time) and once the connector is delisted.

**Comment 2, `enabled`.** This comparison mixes two kinds of ID. `directory_connector.id` is the directory listing's tagged ID, prefixed `mcpd_` and identical for every organization. An organization's enabled connector has a distinct `mcpsrv_` ID.

**Comment 3, nulls.** `name` can be null, so `.upper()` can fail. After delisting it holds the name the directory last gave the connector, or null. `description` is null when the listing gives none or once delisted, and `directory_url` is null when the listing has no page yet or once delisted.

**Comment 4, hidden listings.** The object defines `type`, `id`, `name`, `description`, `directory_url` and `url`, but only `id` is set when the connector directory does not show the listing to the organization.

Suggested version:

```python
def describe(block):
    c = block["directory_connector"]
    label = c.get("name") or c["id"]
    extras = [c.get(k) for k in ("description", "directory_url", "url")]
    return " | ".join([label] + [e for e in extras if e])
```